During exam week, the tutors on an online test-prep platform want their Slack channel free of Claude's replies. A developer proposes destroying the channel's Terraform resource, on the theory that no resource means no Claude.

That plan can backfire in Claude Tag, whose API (beta, Claude Enterprise organizations only) manages Claude's settings in Slack. A removed channel inherits whether Claude is on, for example from the workspace's value, so Claude can come back. Removal also deletes the channel's settings, sessions, and memory permanently.

The fix is to keep the `anthropic_beta_claude_tag_slack_channel` resource, set `enabled = false` in `settings`, and run `terraform apply`:

```hcl
resource "anthropic_beta_claude_tag_slack_channel" "tutors" {
  slack = {
    workspace_id = "T01ABCD2EFG"
    channel_id   = "C0123456789"
  }

  settings = {
    enabled = false
  }
}
```

Any other settings worth keeping stay in the block, because Terraform clears a setting that is left out, except the channel's reply mode.